An instructional coach reading through the skills included with Claude for Teachers notices something. The command that builds the Word versions of tiered lesson materials also writes web-page copies, and he wonders whether teachers will be told about two sets of files.

They should not be. On its Word path, where every document is an editable Word file, the `k12-lesson-differentiation` skill in Anthropic's `anthropics/k12-teacher-skills` repository sets a rule for Claude's wording. The only format word allowed in Claude's prose is "Word document". Claude is also told never to link or name the `.html` files that the render command writes.

Those `.html` files do stay on disk. They are working files, and the skill tells Claude to leave them in place because later revision turns re-render from the working files. The teacher only sees the Word documents.